**Q: If I tell Claude for Manufacturing to "just query the production database," I assume the custom-connector skill says no and leaves our DBA to work out an alternative?**

The refusal is only part of the reply. For database access, Tier 4 on the skill's access ladder, Claude is told to decline direct access, name the outage risk, and supply a draft read-only view definition in that same reply. The draft is a `CREATE VIEW` scoped to the entities named in Step 2, the scoping step. It must appear as a SQL block the DBA can read in the reply, not only as a file written to disk. The skill's reasoning is that declining without the draft hands the work back.